**Q: `/autofix-pr` used to fail with nothing but an exit code. Any better now?**

It became more informative in Claude Code 2.1.273, in two places. First, when the `gh pr view` command fails, `/autofix-pr` shows gh's own error, such as a sign-in, SAML or rate limit problem, instead of a generic exit-code line.

Second, when GitHub webhook delivery couldn't be set up for the pull request, `/autofix-pr` now says why instead of showing a generic warning. One example of such a reason is that no GitHub account is linked. Both changes shipped in the same 2.1.273 release.